**16,000 tokens seems like a lot for a summary. Do I really need that on `claude-opus-5-6`, and is it ever too little?**

Yes to both. Claude Opus 5.6 writes long summaries, so on-demand compaction requests on that model (Claude API beta, header `compact-2026-09-04`) should set `max_tokens` to at least 16,000. The limit covers the entire call, including any thinking before the summary, and a call that reaches it returns no summary.

The figure rises with the effort level. At `xhigh` or `max`, use at least 64,000 and stream the response. When streamed, the `compaction` block still arrives whole: one `content_block_start` event carries the complete block, `content_block_stop` follows, and there are no `content_block_delta` events to assemble.